Omar, who builds scheduling agents for a piano tuning service, typed the bare agent ID into both boxes when tying a login account to his agent. Only one of those boxes should hold it.

In a Keycloak realm that accepts workload authorization grants from self-hosted Claude Managed Agents, the user's **Identity provider links** tab takes the agent ID as **Username**, but **User ID** must be the grant's `sub`. To build it, Omar takes the deployment's issuer URL, writes `wimse` where `https` was, and appends `/issuers/default/agent/` followed by the agent ID:

```text
wimse://<issuer URL after https://>/issuers/default/agent/<agent ID>
```

One exception changes the middle segment. When the deployment's operator gives a tenant ID for that agent, the tenant ID goes where `default` is.